To name its log files, an auto-parts reseller's agent takes the active window title and drops it into a shell command. It also forwards clipboard text to another service as is. The agent works in supplier catalogs that strangers wrote.

Both shortcuts are unsafe with the computer toolset, in beta in the Claude Python and TypeScript SDKs. Everything on the screen is untrusted, and that includes window titles and clipboard text. The driver, the code that operates the desktop, shouldn't run such content or pass it along unchecked.

The screen also steers the next action of the model running the agent, such as `claude-sonnet-5-6`. A catalog page or a pop-up notification can attempt to make it type into the wrong window or trigger an action with real effects. The SDK doesn't handle this step, so the checks belong in the driver and the deployment.